**Is Amazon Bedrock's model list the same as the Claude API's?**

*I assumed anything that supports mid-conversation system messages on the Claude API does so on Amazon Bedrock too. True?*

The Amazon Bedrock list is shorter. There, appending `role: "system"` messages to `messages` through the Messages API is available for Claude Fable 5.1, Claude Fable 5, Claude Mythos 5.1, Claude Mythos 5, Claude Opus 5.5, Claude Opus 5, Claude Opus 4.8, Claude Sonnet 5.5, and Claude Haiku 5.5. Four models supported on the Claude API are absent: Claude Fable 5.2, Claude Mythos 5.2, Claude Opus 5.6, and Claude Sonnet 5.6. Amazon Bedrock (`bedrock-runtime`) is a separate listing with its own models. It does include those four, omits Claude Mythos 5, and supports the feature through InvokeModel only, not Converse.